Grader feedback from Outcomes in the Claude Managed Agents beta, where a second agent grades work against a rubric, does not arrive as bare text. Server boilerplate surrounds it: "An independent grader found" starts the opening, each criterion is marked "(met)", "(partially met)" or "(not met)", and "Please revise your work" starts the trailer. For a cleaner display, the Claude Cookbook strips these in Python with `re.sub`, applied to the `explanation` field of `span.outcome_evaluation_end`.

```python
import re

# ev is a span.outcome_evaluation_end event
s = re.sub(
    r"^An independent grader found.*?:\n\n- .*?\((?:partially |not )?met\): ",
    "",
    ev.explanation,
    count=1,
    flags=re.S,
)
s = re.sub(r"\n\nPlease revise your work.*$", "", s, flags=re.S)
print(s)
```